A university lab manager, Kwame, wants to look back at what happened on his group's shared boards in Zoom: which sessions took place and what activity each one held.

The Archiving endpoints of the Zoom Whiteboard API serve that purpose. The Whiteboard reference in the Zoom plugin, a partner-built Claude plugin in Anthropic's knowledge-work-plugins repository, lists three, all using GET:

```
GET /whiteboards/sessions
GET /whiteboards/sessions/{seesionId}
GET /whiteboards/sessions/activity/download/{path}
```

The first lists whiteboard sessions. The second lists the activities of a session. The third downloads a whiteboards activity file, located by its `path` parameter. One detail may catch Kwame's eye: the Zoom plugin's reference spells the second path's parameter `seesionId`, with a double e, and a search of that file for the usual spelling of "session ID" would miss it.